SessionStart hooks in Claude Code fire in local sessions as well as cloud ones, so an install script meant only for the cloud needs a way to tell where it is running. Begin the script with this early exit:

```bash
if [ "$CLAUDE_CODE_REMOTE" != "true" ]; then exit 0; fi
```

On a local machine the condition holds and nothing is installed. Inside a cloud session's VM the script continues, because there `CLAUDE_CODE_REMOTE` equals `true`.